The address `https://mcp.render.com/mcp` is where an AI app or agent connects in order to manage Render cloud infrastructure with natural language. A connection to it can be made with a Render API key, and OAuth is the other option. Render runs the service at that URL, and the service is Render's official MCP server, the one offered as a connector in the Claude marketplace.